**Explain by Scrimba: An Overview**

Explain by Scrimba is a plugin in the Claude marketplace, where it can be added to Claude. It lets a person ask their agent to explain something and receive the answer as an instant narrated slideshow. The range of subjects is broad by design. Scrimba names several kinds of material the plugin can take on: a concept, a document, an architecture, a codebase, and a git branch or pull request (PR). A pull request is a proposed set of code changes submitted for review, so the plugin covers both abstract ideas and concrete pieces of software work.

Scrimba describes the slideshows as built live. They combine animations, diagrams, maths and code, and the finished result is delivered at a scrimba.com link that can be shared with others.

Two components make up the plugin. The first is called Scrimba Explain, and its role is to connect to scrimba.com. The second is called explain, and it is the part that creates a Scrimba video explainer. A request to explain a topic goes to the agent, the explain component produces the explainer, and the output is rendered on scrimba.com, the site that Scrimba Explain connects to.